While checking a slide's markup, a presentation designer at an advisory firm finds an orange dashed rule and has three questions: why it lies flat, how thick it is, and whether orange must stay.

The markup follows the dashed-line example in the PowerPoint XML reference of the pitch-deck skill (Pitch Agent plugin, anthropics/financial-services repository):

```xml
<p:spPr>
  <a:xfrm>
    <a:off x="500000" y="4500000"/>
    <a:ext cx="5000000" cy="0"/>
  </a:xfrm>
  <a:prstGeom prst="line">
    <a:avLst/>
  </a:prstGeom>
  <a:ln w="12700">
    <a:solidFill>
      <a:srgbClr val="E67E22"/>
    </a:solidFill>
    <a:prstDash val="dash"/>
  </a:ln>
</p:spPr>
```

The line is horizontal because `<a:ext cx="5000000" cy="0"/>` sets its height to zero. Its thickness comes from `<a:ln w="12700">`; sizes are given in EMUs, the unit of PowerPoint's XML, and 12700 EMUs make 1 point. The color `E67E22` is only a placeholder, so the designer should replace it with one of the template's brand colors.